**Default-deny egress and network isolation for Claude Code self-hosted runners**

Default-deny network egress restricts the outbound traffic of runner and session containers, and the organization enforces it at its own network boundary. It should be applied on every Claude Code self-hosted environment, a feature in public beta on Team and Enterprise plans. Network isolation is a companion measure: each runner container gets a network namespace of its own, so it doesn't share the loopback address of the host or of other containers.